**Why some Claude Enterprise settings return to defaults**

Certain organization-wide configurations go back to their default values when a Claude Enterprise organization moves to a HIPAA-ready state. To see which ones, consult the Implementation Guide, available for download in the setup flow, or the onboarding modal. Organization settings offer no way to undo the move after the Business Associate Agreement (BAA) has been accepted. Both effects come from enabling HIPAA.